**Which Claude models can cache prompts?**

*New here. I want to reuse a long prompt cheaply across calls. Do I need a particular model, or is the one-field version limited to the newest releases?*

Every active Claude model supports prompt caching, the feature that lets the Claude API resume from an already processed prompt prefix. That covers both ways of enabling it. Automatic caching uses one top-level `cache_control` field, and explicit caching places `cache_control` on individual content blocks. Supported models include `claude-opus-5-6`, `claude-sonnet-5-6`, `claude-haiku-5-5` and `claude-sonnet-4-6`.

The restriction to watch concerns the platform. Automatic caching isn't available on Amazon Bedrock (`bedrock-runtime`), where a top-level `cache_control` returns a 400 error, so use explicit breakpoints there.